**Q: Background session moved itself into a worktree. If its process gets restarted from agent view, does the conversation survive?**

Yes, on Claude Code v2.1.207 and later. That release made a background session that moved into a worktree keep its conversation when its process is restarted from agent view.

For context, a background session is a full Claude Code conversation that keeps running without a terminal attached, and a worktree is a separate git working directory in which a session can isolate its work. Agent view is the screen opened with `claude agents` that shows which sessions are running, which need input, and which are done. It is in research preview.